Progressive disclosure describes how an Agent Skill can expand in stages. At its simplest, the Skill is one `SKILL.md` file with metadata in YAML frontmatter and instructions in Markdown. As it grows, the author bundles further content in the Skill's directory, and Claude loads that content only when needed. `SKILL.md` serves as the overview that directs Claude to those detailed materials, much as a table of contents does in an onboarding guide.